When you want Claude Code's edits kept apart from the main checkout of your repository, run the session in a fresh git worktree. Starting Claude Code with the `--worktree` flag does this. Expect the whole repository to be checked out into the new worktree, because a full checkout is the default unless the `worktree.sparsePaths` setting lists a smaller set of directories.